An IT administrator is reviewing a plugin that a team has connected to Claude, and she has one question: does it only read monitoring data, or can it also send messages and create things? The plugin is the Dynatrace MCP Server from the Claude marketplace.

Its tool list goes beyond queries. Three tools are for sending: `send_slack_message`, `send_email` and `send_event`. A fourth, `create_dynatrace_notebook`, is named for making a Dynatrace notebook, and a fifth is `reset_grail_budget`. These five sit alongside tools such as `execute_dql` and `list_problems`, so she cannot record the plugin as lookup-only.

Her review should include its status too. The package is deprecated and no longer maintained, and the listing recommends Dynatrace-for-AI + dtctl for local development and the Dynatrace Remote MCP Server for agent-to-agent use cases.